A parcel-delivery company sorts customer complaints with Claude Haiku 4.5. Ambiguous messages, such as a box that arrived both late and damaged, sometimes land in the wrong queue, so the developer wants the model to reason before choosing a category. She has heard that newer setups let Claude decide for itself when to think.

That newer mode is adaptive thinking, and Claude Haiku 4.5 lacks it. Where adaptive thinking isn't available, the fit is extended thinking, which sets a fixed thinking budget with `budget_tokens`. Claude Haiku 4.5 and the deprecated Claude Opus 4.5 have only extended thinking. In the Anthropic Python SDK:

```python
import anthropic

client = anthropic.Anthropic()

response = client.messages.create(
    model="claude-haiku-4-5-20251001",
    max_tokens=16000,
    thinking={"type": "enabled", "budget_tokens": 10000},
    messages=[{"role": "user", "content": "Categorize: my parcel came late and crushed."}],
)
```

She should keep `budget_tokens` until the service moves to a model with adaptive thinking.